**Recovering from a hung bash command**

A hung command requested through Claude's bash tool may have launched other processes, and it leaves the application's persistent shell unusable. Once the deadline has passed, recovery means killing the shell and every process the command launched, then bringing up a new session. Claude also needs to hear what happened. The application returns a message such as `Error: command did not finish within 30 seconds` through the Claude API, packaged as an error `tool_result` (`is_error: true`).